**Self-test for Claude administrators, with answers**

A Claude Console organization is for building with the Claude API and is divided into workspaces. A Claude Enterprise organization is for Claude apps such as claude.ai. A parent organization holds linked organizations of either kind.

**1. A Console member can use three workspaces. How many roles does she hold?**
Four: one organization role, such as admin or developer, and a role in each of the three workspaces. By contrast, an Enterprise member has one organization role, with primary owner, organization owner, and user as examples.

**2. What ties a Claude Enterprise member to a custom role, and where does it belong?**
A group makes that connection. Groups belong to the parent organization.

**3. A parent has five linked organizations. How many times is the Compliance API turned on?**
Once, for the parent. The Compliance API reads records for audits, and after it is on for the parent it applies to all five.

**4. A request in a workspace named Research creates a batch and a file. Where are they afterward?**
In Research. A request to Claude runs in one workspace, and the files and batches that it creates stay in that workspace.

**5. A Console admin asks where inference runs, and then how long Anthropic keeps data. Is that one topic?**
It is two. Data residency sets where inference runs and where data is stored. The length of time that Anthropic keeps data is data retention, which includes zero data retention.